**When Claude Desktop fails to install for standard users through Intune**

If an Intune rollout of Claude Desktop for Windows (a Team or Enterprise deployment) fails for people without admin rights, check how the MSIX was uploaded. Added as a line-of-business (LOB) app, it lands in user context. The remedy is machine-wide provisioning, done before users sign in or wrapped in a Win32 app or PowerShell script, since the LOB app type has no way to execute the command. The command is `Add-AppxProvisionedPackage`:

```powershell
Add-AppxProvisionedPackage -Online -PackagePath "Claude.msix" -SkipLicense -Regions "all"
```